A schema-generation prompt asks Claude to turn a function into a JSON schema for tool calling with the Claude API. Something like the following works:

"Write a valid JSON schema spec for the purposes of tool calling for this function. Follow the best practices listed in the attached documentation."

The wording refers to two things that you supply with it: "this function" is the code of your tool function, and "the attached documentation" is Anthropic's tool use documentation.